**Enforcing SMART scopes on a FHIR server**

Rejecting an under-scoped request with HTTP 403 "Insufficient scope" requires knowing which permission letters a token grants per resource. The Python/FastAPI example in Anthropic's Claude for Healthcare plugin splits the scope string, matches each scope with a regex, and normalizes SMART v1 words to v2 letters:

```python
def parse_smart_scopes(token_scopes: str) -> dict:
    """Parse SMART scopes into a permissions structure."""
    permissions = {}
    for scope in token_scopes.split():
        match = re.match(r'(patient|user|system)/(\w+|\*)\.([cruds]+|read|write|\*)', scope)
        if match:
            context, resource, perms = match.groups()
            if perms == 'read': perms = 'rs'
            elif perms == 'write': perms = 'cud'
            elif perms == '*': perms = 'cruds'

            if resource not in permissions:
                permissions[resource] = set()
            permissions[resource].update(perms)
    return permissions
```

The 403 is raised by `check_scope` in the fhir-developer skill's `smart-auth.md`, after it combines resource-specific and `*` permissions.